`group_by[]` breaks project rows out further on the beta Claude API endpoint `GET /v1/organizations/analytics/projects` (Claude Enterprise, `read:analytics` scope): `user_id` splits them per member and `rbac_group_id` per RBAC group. It holds at most 100 entries, and an unsupported dimension returns 400. Grouped rows include the dimension values as additional fields and page through `next_page` like ungrouped ones. With `rbac_group_id`, a user counts toward every group held at any point during each covered UTC day, so the rows overlap and can sum above org-level totals.

```
GET /v1/organizations/analytics/projects?group_by[]=user_id
```